**Looking up a single allow or block entry on a Claude Tag Bundle**

To inspect one allow or block entry on a Claude Tag Bundle rather than the whole list, a client sends a GET request with the entry's `domain_id` appended to the Bundle's `domains` path. Such an entry is called a Bundle Domain, and the beta Claude API operation that fetches it is named Get Bundle Domain:

```
GET /v1/organizations/claude_tag/bundles/{bundle_id}/domains/{domain_id}
```